**I assumed `failed_check_accepted_risk` lines up with `control_failed`, since both say "failed". Right?**

Wrong pairing. In Compliance API Security posture data, the endpoint response's `status` and the Activity Feed activity's `status` use different values, and no response status pairs with `control_failed`. The response value `failed_check_accepted_risk` pairs with `accepted_risk`, just as `attested_accepted_risk` does, and `attested_completed` pairs with `completed`. These pairings hold while the attestation is in effect. As a Python lookup from response status to activity status:

```python
PAIRS = {
    "attested_completed": "completed",
    "attested_accepted_risk": "accepted_risk",
    "failed_check_accepted_risk": "accepted_risk",
}
```